In a planning spreadsheet for a school's homework-question router, one column multiplies every old token count by 1.3. The developer measured the prompts on Claude Haiku 4.5 and wants numbers for Claude Haiku 5.5 without measuring again. The prompts range from essay questions to algebra problems to vocabulary lists.

The multiplier gives a first guess only. Claude Haiku 5.5 uses a newer tokenizer (the step that divides text into tokens), and the same input text yields approximately 30 percent more tokens than on Claude Haiku 4.5. That figure is an approximation, and the exact increase depends on what the text contains. A single factor applied to essays, equations and word lists alike may miss in either direction.

The dependable method is to recount real prompts of each kind on Claude Haiku 5.5 and replace the multiplied column with measured values.